**Video SDK Licensing Questions in the Zoom Plugin for Claude**

The Zoom Plugin is a partner-built Claude plugin kept in Anthropic's `knowledge-work-plugins` GitHub repository. It helps with planning, building and debugging Zoom integrations. Its `video-sdk` skill includes a short reference file, `licensing-and-entitlements.md`, titled "Video SDK Licensing and Account Prereqs". An SDK is a software development kit, and this file deals with the account side of Zoom's Video SDK.

The reference starts from two questions that it identifies as common on forums. One is “How do I assign a Video SDK license to a user?” The other is “Why does Video SDK feature X not work on this account?”, where X stands for whichever feature is failing.

Under the heading "What to Ask", the file gives three questions for working through such problems. The first is whether the account is enabled for Video SDK. The second is which plan or entitlements are enabled for the account, entitlements being the capabilities that the account has been granted. The third is whether the developer is using features of the UI Toolkit (UI meaning user interface) that require paid add-ons.

That last question rests on a point about availability: according to the reference, some UI Toolkit features depend on paid add-ons. It names recording, phone and captions as examples and ends the list with "etc.", so the three are illustrations and not a full inventory.